# Worked example: a Claude login left on a shared computer

Priya signs in to claude.ai on a shared computer, finishes her work and leaves without logging out. She remembers that evening and considers waiting for the login to expire.

**How long would waiting take?** Her login created a session lasting 28 days, and that is how long the account stays logged in if it is inactive on the web app. The wait could be longer. Any action on claude.ai, even a page reload, causes the session to refresh automatically every hour to 28 days from that moment, so activity in that browser would push the end date out.

**The better option.** Claude lets her log out of all active sessions. A forgotten login on a shared device is one of the cases where this is particularly useful, and suspected unauthorized access to the account is another.

**What she does.** At home, Priya opens claude.ai in a web browser and signs in. She uses a browser because the option isn't currently in the Claude apps for iOS or Android. She clicks her initials in the lower left corner, selects "Settings", and goes to the "Account" section. There she clicks "Log Out" and confirms when prompted, which ends the session on the shared computer along with her others.

**If she couldn't sign in.** Priya would then contact the Support team, using the message icon in the bottom right of any Claude Help Center page.